A workspace role can make key creation possible when your role in the Claude Platform organization is user. Pick a workspace in which you are a Workspace Admin, Workspace Limited Developer, or Workspace Developer. Go to the API keys page in the Claude Console and start a Developer API key with **Create key**. Should the dialog open with other ways to connect, choose **Somewhere else**. The last step is to select that workspace under **Scope**.